Claude Desktop on 3P (third-party) with Microsoft Foundry is a deployment in which the Claude Desktop app uses Claude models served through Microsoft Foundry. IT administrators carry out the deployment in three parts. They set up Microsoft Foundry, they choose an authentication approach for their organization, and they configure the app to use the Claude models on Microsoft Foundry. The authentication choices are a shared API key, in-app Microsoft Entra ID sign-in, and a credential helper.